Every reporter believes their bug breaks everything, and Chidi, who triages issues for a Model Context Protocol (MCP) SDK, needs a firm line for which non-security failures count as critical. Today one report says clients cannot connect to any server, and another says an error message is confusingly worded.

For the `P0` (critical) priority label that MCP SDK repositories use, a core functionality failure is one that prevents basic MCP operations. Those operations are connection establishment, message exchange, and use of the core primitives: tools, resources and prompts. The first report blocks connection establishment, so Chidi labels it `P0`. The confusing wording prevents none of these operations and gets a lower priority if actionable. The other route to `P0` is a security vulnerability with a CVSS score of 7.0 or higher.